Volunteers at an astronomy club chat with a Python stargazing assistant through the whole night, and the developer wants late questions to go out as small requests.

Message threads, a Messages API beta, let the server hold the conversation briefly so that later turns send only new messages. The thread helper in Python `anthropic` 2.2.0 or later manages one:

```python
import anthropic

client = anthropic.Anthropic()

thread = client.beta.messages.thread(
    model="claude-opus-5-6",
    max_tokens=16000,
    cache_control={"type": "ephemeral"},
    system="You help amateur astronomers plan observations.",
)

thread.send({"role": "user", "content": "I have a small refractor."})
reply = thread.send({"role": "user", "content": "What should I look at first?"})

for block in reply.content:
    if block.type == "text":
        print(block.text)
```

Building the helper sends no request. The first `thread.send` creates the thread, and each later call continues it and returns a reply with ordinary `content` blocks. The `cache_control` argument is optional and caches each turn, since threads cache nothing by themselves.